**For ages I've ended my prompts with "reply only in JSON with these fields" and hoped for the best. Is that still the way to do it?**

Claude Platform has a dedicated feature for this, called structured outputs. You give a JSON schema, which is a formal description of the shape that you want, and the feature makes Claude's response follow that schema.

Suppose you sort bug reports and need each result to have a title, a severity and an affected component. With structured outputs you describe those fields in the schema, and the response follows it. The schema comes from you as the developer, so the layout can be the one that your downstream code already reads.